For a wealth management firm preparing a vendor diligence review, Anthropic announced that it would go over what documentation is available and how protections vary from one plan to another. The same agenda promised a look at the audit, logging and supervision options offered as of the session. These items belonged to Anthropic's October 20, 2026 webinar, "Claude for Financial Advisors: Your Cowork Security and Compliance Questions, Answered."